A `Response` object is what the SDK hands back when a file's contents are fetched from the Claude Platform Files API. This applies, for example, to a report that a Claude Managed Agents agent saved in `/mnt/session/outputs/`. The HTTP request behind it is a `GET` whose path ends in `/content`, namely `/v1/files/{id}/content`, while the shorter `/v1/files/{id}` returns metadata. The beta SDK call that performs the download, in TypeScript-style syntax, is:

```ts
client.beta.files.download(id)
```